# Troubleshooting: a local Claude Code mod does not show what you expect

**Symptom.** You built a local Claude Code mod named `gallery`, and either `/gallery` does not open its pane or the pane is not showing the sample you copied. Compare your setup with a working one, point by point.

**Are the three files in place?** A minimal mod is a directory with `.claude-plugin` and `hooks` directories inside it:

- `gallery/.claude-plugin/plugin.json`, the manifest
- `gallery/hooks/hooks.json`, which names the entry point
- `gallery/hooks/register.js`, the JavaScript code

**Is the manifest under `.claude-plugin`?** It must be saved as `plugin.json` there. A working one reads:

```json
{
  "name": "gallery",
  "version": "0.1.0",
  "description": "Opens a pane that draws one sample",
  "author": { "name": "Your Name" }
}
```

**Does `hooks.json` point at your code?** The key is `modules` and the value is an array:

```json
{ "modules": ["./register.js"] }
```

**Did you launch from the right place?** Start Claude Code in the directory that contains `gallery`, passing the mod's directory name, and then type `/gallery` at the Claude Code prompt:

```bash
claude --plugin-dir ./gallery
```

**Did you treat a gallery sample as a full mod?** Samples from the interface gallery for mods hold the code for one element and its nested content only. Paste a sample into `register.js` so that it follows `return` in the `ui.render` handler, which is the handler that draws the pane's content. It replaces the element that was there, such as `Text({ children: ['Plain text'] })`. Save the file and run `/gallery` once more to see the result.